# Design note: governing web fetches across an organization in Claude Code

**Scope.** This note is for administrators who maintain managed settings and support developers using WebFetch and `web-fetch`, the built-in subagent that reads pages for Claude.

**Express fetch restrictions as permission rules.** A managed CLAUDE.md doesn't reach the subagent, which launches with no CLAUDE.md files. Controls that do cover its fetches are `WebFetch` permission rules and the `PreToolUse` and `PostToolUse` hooks matching `WebFetch`.

**Place subagent lifecycle hooks in managed settings.** `SubagentStart` and `SubagentStop` hooks run for `web-fetch` only when defined there. Developers working in any other settings file should use a `PreToolUse` or `PostToolUse` hook that matches `WebFetch`.

**Account for the model allowlist.** The subagent defaults to the model behind the `haiku` alias. Leaving that model out of `availableModels` moves the subagent onto the model of the conversation that launched it. Running every subagent on one model is the way to select it explicitly.

**Triage reports that no page can be fetched.** Ask the developer for `/status` output from a terminal or VS Code session.

* `HIPAA` on the `Organization configuration` line means WebFetch is off.
* An `Organization policy` line that reports a failed load and names web fetch may state a fix to follow. The tool comes back without a restart after a policy allowing it loads.
* With neither present, the likely causes are `WebFetch` listed under `deny` in a settings file or `CLAUDE_CODE_DISABLE_WEB_FETCH` set to `1`. The developer removes the rule, or unsets the variable and opens a new session. Removing a deny rule from managed settings falls to the administrator.